A hospital ward handoff assistant lets Claude call a tool that pages a nurse about one patient. So that Claude can never name someone who isn't on the ward, the developer rebuilds the tool's list of allowed values each shift from the current patients' names.

On the Claude API, this places protected health information (PHI) where it must not go. With structured outputs, or tools with `strict: true`, the API compiles JSON schemas into grammars that are cached separately from message content. Those cached schemas don't receive the same PHI protections as prompts and responses. The restriction applies to property names, `enum` values, `const` values, and `pattern` regular expressions.

The fix is a generic schema with a plain text field for the patient and no names in its definition. The ward roster moves into message content, where HIPAA safeguards protect it, and application code checks Claude's choice against the roster.